**Q: A reviewer flagged my pull request because I wrote the Haiku model name without a date. I was copying our Microsoft Foundry config. Who's right?**

It depends on where the request goes. On Microsoft Foundry, and on Claude Platform on AWS too, `claude-haiku-4-5` with no date is the model ID for Claude Haiku 4.5, so your config is correct there. The Claude API also accepts that string, but treats it as a convenience alias, a shorter name that resolves to the pinned snapshot `claude-haiku-4-5-20251001`. If your pull request targets the Claude API, both forms reach Claude Haiku 4.5. The dated one names the snapshot directly, which may be what your reviewer was asking for.